Before cutting over from Amazon Bedrock, the owner of a production system that depends on retention guarantees should ask two questions about Claude Platform on AWS. Is Anthropic's retention program enabled for the organization, and does it cover each model the system calls? The program is opt-in, follows first-party Claude API policy, and comes by request to the Anthropic account representative. It did not apply on Bedrock. Its name is Zero Data Retention, or ZDR.